**We added `order_by=updated_at` to our remote session listing, and 429s started the same day. Coincidence?**

Probably not. In the Compliance API, the list of remote sessions (sessions that run in the cloud, `GET /v1/compliance/apps/sessions/remote`) has a lower limit for requests that use `order_by=updated_at`. It is one of several limits that apply to each parent organization in addition to the shared 600 requests per minute:

- The remote session endpoints carry a second request budget.
- Their list has the lower limit for `order_by=updated_at`.
- The Security posture endpoint has a lower limit of its own.

Exhausting any of them returns a 429. Wait the seconds in `retry-after` and retry. The second remote budget always sends `retry-after: 1`, a minimum wait, so back off exponentially if that 429 repeats.